**Q: I'm writing teardown code for self-hosted Claude Managed Agents. My agents write to memory stores. What's the safe sequence for getting rid of a session?**

Archive the session first, then delete it. A sandbox can hold changes to memory stores that it hasn't saved yet, and deleting the session outright loses them. Archiving gives the sandbox time to save those changes, so the delete belongs after that step.

Handle ordinary files separately and earlier. On Docker Compose, an archived session's `/workspace` volume is removed within about 1 hour (a session that ended by a failure keeps it until 7 days after its last turn). Have the agent upload or push anything you want to keep before teardown begins.